Three refunds came through last month at a kitchenware shop, and the owner filed them under difficult customers. She has also started sending orders in two boxes when stock runs short, and her inbox feels busier.

The churn guidance in the review-reputation skill, part of Anthropic's Small Business plugin, reads both details as warnings. On refunds it says: "Three refunds on the same SKU is a product problem, not three unhappy people." A SKU identifies one product, so if all three refunds trace to the same pepper mill, the mill is the thing to examine.

On shipping, the guidance says partial or split shipments generate "where is the rest of my order" contacts a week or two later. The skill therefore has Claude surface repeat refunds against one product or date range, and any rise in partial or split shipments, when it reads Shopify order patterns.